A music-streaming startup's playlist-curation service runs some jobs on Claude Opus 4.7 and others on Claude Opus 5.5. Its developer hopes Claude Sonnet 5.6 can supply planning help to both kinds of job.

Planning help during generation is what the advisor tool provides (beta, Messages API type `advisor_20260301`): the executor does the task and consults the advisor named in the tool's `model` field. Claude Sonnet 5.6 (`claude-sonnet-5-6`) can advise nine executors: Sonnet 5.6, 5.5, 5 and 4.6, Opus 4.8, 4.7 and 4.6, and Haiku 5.5 and 4.5. The Opus 4.7 jobs are covered.

The Opus 5.5 jobs are not. Executors on Opus 5, Opus 5.5, Opus 5.6, or a listed Fable or Mythos model accept no Sonnet advisor at all, and such a pair gets a `400 invalid_request_error`. Using `claude-opus-5-5` as the advisor works for both job types.